**Code review: session creation for a Console-built agent (Python SDK)**

The pull request adds this call for Claude Managed Agents, where `client` is the Python SDK client:

```python
session = client.beta.sessions.create(
    agent="agent_01J8XkN5uT3vHpLqRfWdY2",
    environment_id="env_01K2mPsT7hNwR4jXuLvCqD8",
    title="My first session",
)
```

**Arguments: approved.** The `agent` parameter receives the agent ID and `environment_id` receives the environment ID, which is the correct mapping. Note the asymmetry in names: the first is `agent`, with no `_id` suffix, while the second has one.

**Origin of the IDs: please confirm.** An agent built in the Claude Console reaches code by way of two values copied from Console, its agent ID and an environment ID. Check that both strings match what our Console shows for the agent we tested.

**Beta status: add a comment.** The call sits under `client.beta`, and Managed Agents is in beta on the Claude API as well as on Claude Platform on AWS. The feature requires the beta header `managed-agents-2026-04-01`, so record that value next to this code for future maintainers.

**Session lifetime: worth knowing.** Each call creates a stateful resource, and the session's transcript persists until we delete it. Managed Agents (`/v1/agents`, `/v1/sessions`, `/v1/environments`) is not eligible for zero data retention (ZDR) unless it is self-hosted under Legacy ZDR.